**We manage Claude Desktop on 3P from the Enterprise Admin Console. I assume I still export a config file from the app to switch us to Claude Platform on AWS?**

No export is needed. Organizations that use the Enterprise Admin Console enter the connection in the console instead. On claude.ai, switch to your deployment's organization and go to **Organization settings > Desktop 3P > Connection**. Set **Inference provider** to **Claude Platform on AWS**, fill in **Workspace region** and **Workspace ID**, choose a **Credential kind**, and complete the fields for that method. Unless you use a helper script, add a full model ID under **Models**. Click **Save changes**, then onboard your users.

Check before saving whether the console manages Claude Code outside Claude Desktop, which doesn't use this connection, or Claude for Microsoft 365, which can't connect through it.